The Claude apps gateway, a self-hosted control plane for Claude Code, takes the place of three things, according to Anthropic's changelog. The first is a cloud credential for every developer. The second is settings pushed to every laptop. The third is separate tooling for seeing who spent what.